A Ruby developer who wants to move an application onto version 2 of Anthropic's Ruby SDK might first look for instructions inside the anthropics/anthropic-sdk-ruby repository. The migration note kept there is only a pointer and contains none of the steps. Upgrade instructions live with the Claude API documentation instead, in a document called the migration guide, which is the one to follow when upgrading the Anthropic Ruby SDK to version 2.